A subtitle-translation service lets project leads type a model name into a config file. Some lines are plain and others are puns that need working out, so the developer wants a startup check that only accepts models able to scale their reasoning per line.

Adaptive thinking is the match: Claude determines for each request whether to think and for how long. On the Claude API, 18 models support it, in both the Messages API and Managed Agents:

* **Claude Opus:** 5.6, 5.5, 5, 4.8, 4.7 and 4.6
* **Claude Sonnet:** 5.6, 5.5, 5 and 4.6
* **Claude Mythos:** 5.2, 5.1, 5 and Preview
* **Claude Fable:** 5.2, 5.1 and 5
* **Claude Haiku:** 5.5

A Messages API request sets `thinking` to `{"type": "adaptive"}`, which works whether the model thinks by default or only when asked. This allowlist is for the Claude API; the cloud platforms have their own lists.